A team running a recipe-planning app already calls the Claude API and has been told to move its model traffic onto the company's AWS account, where logins and invoices are managed. The developers worry that they will have to redesign every request and response handler.

Claude in Amazon Bedrock fits this move. It serves Claude through the Messages API, in the same shape that the Claude API uses, so the team keeps working with a format it knows. Requests go to Amazon Bedrock's `bedrock-mantle` endpoint at this path:

```
/anthropic/v1/messages
```

What changes is the surrounding setup: authentication, billing and security boundaries are AWS-native. The team authenticates through a Bedrock service role, an IAM assumed role or a bearer token, and enables Amazon Bedrock model access in its AWS account for each Claude model that the app will call.